**Cut text versus a refused tree**

Oversized content from a Claude Code mod meets two different outcomes. Text beyond 100,000 characters in one tree is simply left undrawn, while the earlier characters appear. A structure that is `nested more than 100 lists and objects deep`, or that has `more than 1000000 values once written out`, is refused, a check that requires v2.1.326 or later and counts prop values as part of the depth and size. Both rules apply to the element tree returned from `ui.render`.